**Letting Claude call my tool from code execution (Java)**

*Can code that Claude runs call one of my own tools? If so, what do I set in Java, and does the follow-up request need anything special?*

This is programmatic tool calling, a non-beta feature of the Claude API Java SDK sent through `client.messages()`. The types involved are `CodeExecutionTool20260120`, `Tool` and `ContentBlockParam`.

On your `Tool` builder, allow code execution as a caller:

```java
.addAllowedCaller(Tool.AllowedCaller.CODE_EXECUTION_20260120)
```

The follow-up does need one addition. On the next request, pass the container id from the response you just received:

```java
.container(response.container().get().id())
```

The `20260120` suffix appears in both the tool class name and the allowed-caller constant.